**What has to be in the container image that my Managed Agents spawn script launches?**

It needs the `ant` CLI, with `ant beta:worker run` as the entrypoint, on a base image that provides `/bin/bash`:

```dockerfile
FROM your-base-image
ARG ANT_VERSION=2.24.0
ARG TARGETARCH
RUN ARCH=$([ "$TARGETARCH" = "arm64" ] && echo arm64 || echo amd64) && \
    curl -fsSL "https://github.com/anthropics/anthropic-cli/releases/download/v${ANT_VERSION}/ant_${ANT_VERSION}_linux_${ARCH}.tar.gz" \
 | tar -xz -C /usr/local/bin ant
WORKDIR /workspace
VOLUME /workspace
ENTRYPOINT ["ant", "beta:worker", "run"]
```

The build uses `curl` solely to download `ant`, and `/workspace` is both the working directory and a volume. In this per-session setup for Claude Managed Agents (beta), a started sandbox reads its session details from environment variables, handles that single session, and exits.